An organization that wants research behind its Claude training can start from materials that Anthropic makes freely available: the AI Fluency framework and its courseware. The underlying patterns in how people work with Claude are tracked every month by the AI Fluency Index. To be notified when new research on the subject appears, sign up for the AI Fluency newsletter.